**OAuth finally worked for my Zoom App and I have tokens now! Should I paste them into a config file in the repo so I don't lose them?**

No. The Zoom Apps SDK environment variables reference in the partner-built Zoom plugin, in Anthropic's knowledge-work-plugins repository, classes `ZOOM_ACCESS_TOKEN` and `ZOOM_REFRESH_TOKEN` as runtime-only values. It lists them apart from the standard `.env` keys such as `ZOOM_APP_CLIENT_ID` and `ZOOM_APP_REDIRECT_URI`. The instruction for both tokens reads: "Generate these during OAuth flow; do not hardcode them in repo files." Your app should therefore obtain the access token and the refresh token by running the OAuth flow, and neither value should be written into files in the repository.